**New to OAuth here. When the MCP Inspector pops open a browser tab for a remote server, what actually happens after I click allow? Do I need to paste a token anywhere?**

The flow has no pasting step. The tab that the MCP Inspector opened is the authorization URL, where you sign in and give consent. The authorization server then redirects your browser to the Inspector's callback URL, and that redirect carries an authorization code. From there the Inspector finishes the job: it exchanges the code for tokens, persists those tokens, and retries the original connect, the one that the MCP server had refused. Your part is limited to signing in and consenting in the browser.